An authorization endpoint that redirects immediately leaves you no address to edit while testing the Claude Platform beta for signing up from a connector. The browser's network panel solves this: copy the endpoint's URL from there. You reach the endpoint by adding your test server to Claude as a custom connector and connecting it. Reload the URL with one parameter added, the one that asks your server to sign the person in with Claude and skip your login form, then click the button on your **Continue with Claude** page if you have one. The addition is:

```text
&idp_hint=claude
```